**Does the Python SDK have a separate method for multi-turn chats?**

*I'd expect one function for a one-off prompt and another for conversations. What do I call in Anthropic's Python SDK for each?*

Both use `messages.create`, which sends a Messages API request. A single turn to Claude Opus 5.6:

```python
message = anthropic.Anthropic().messages.create(
    model="claude-opus-5-6",
    max_tokens=1024,
    messages=[{"role": "user", "content": "Hello, Claude"}],
)
print(message)
```

For a conversation, the call, `model` and `max_tokens` stay as they are, and `messages` grows to list the earlier turns in order:

```python
message = anthropic.Anthropic().messages.create(
    model="claude-opus-5-6",
    max_tokens=1024,
    messages=[
        {"role": "user", "content": "Hello, Claude"},
        {"role": "assistant", "content": "Hello!"},
        {"role": "user", "content": "Can you describe LLMs to me?"},
    ],
)
print(message)
```

The earlier `user` and `assistant` turns are needed because the Messages API is stateless by default, so each request carries the full history.